**I'm fairly new to this stack. Our model calls go through an in-house gateway of the `anthropic-messages` type, and I'm told it only accepts non-streamed requests. We're about to upgrade self-hosted Claude Managed Agents from 0.16.0. Does the gateway need to be rebuilt first?**

No, a setting covers this case. Set `inference.gateway.streaming` to `false` in the new release's files.

Without that change, model calls from the new release can fail, because a gateway that rejects streaming is one of the known trouble spots for upgrades from 0.16.0 or earlier. Ask the gateway's owners about web tools too. An `anthropic-messages` gateway that rejects those is a separate case, and its fix is to delete every `web_tools` setting.